Two designs are on Hannah's whiteboard. She builds internal tools for a sales team, and she must decide whether their Zoom assistant should sit openly in calls and use the chat, or listen without appearing at all.

The Zoom plugin's Meeting SDK Bot (Linux) guide, part of a partner-built Claude plugin, gives the criteria. It recommends a Meeting SDK bot, which joins as a real participant, when:

- you need to be visible in the participant list;
- you want to interact with meeting features such as chat and reactions;
- you need local recording control;
- you are processing your own meetings or have user consent.

For invisible, read-only access, the guide points to a different kind of bot built on RTMS, covered in `rtms/examples/rtms-bot.md`. Hannah's assistant has to use chat during her team's own meetings, so the Meeting SDK approach matches and the read-only one does not.